**Escaping a leading at-sign in an `ant` request**

*The text of my message has to begin with `@team`. Structured `--message` flag, Anthropic CLI. Syntax?*

Write the leading character as `\@`, either unquoted or in single quotes within the value:

```sh
ant messages create --model claude-opus-5-6 --max-tokens 1024 \
  --message '{role: user, content: [{type: text, text: \@team please review}]}'
```

The escape is needed in the two places where `ant` expands file references: stdin bodies and structured flag values. Without it, a string starting with `@` is replaced by the contents of the file it names. In a JSON body the escape is `\\@`. Apply it whenever a body can hold text you don't control, because otherwise `ant` sends the named local file.